An old job at a bird-watching site labels sighting notes in bulk with Claude Sonnet 4.5. The developer who inherited it sees "retired" beside that model in Anthropic's price tables and assumes it has vanished everywhere.

A retired model may still be available on other cloud platforms. The exceptions differ by model, and each one still has a listed rate for the Batch API (asynchronous processing at 50 percent off), per million tokens:

| Model | Retired, except on | Batch input / output |
| --- | --- | --- |
| Claude Opus 4.1 | Claude Models on Google Cloud (Google managed) and Bedrock | $7.50 / $37.50 |
| Claude Opus 4 | Claude Models on Google Cloud (Google managed) | $7.50 / $37.50 |
| Claude Sonnet 4.5 | Amazon Bedrock (`bedrock-runtime`) | $1.50 / $7.50 |
| Claude Sonnet 4 | Claude Models on Google Cloud (Google managed) | $1.50 / $7.50 |

Both platforms are partner-operated, so official prices come from AWS or Google Cloud.